A support engineer named Tomasz gets a message from a colleague: "Can you look at this one? Anthropic sent it to us." The message holds nothing but an identifier. Tomasz wants to see that single item without scrolling through everything else his organization has received.

In the Claude platform's beta Compliance API, the Get Review Case endpoint reads one review case. He places the identifier in the path where `{case_id}` appears:

```
GET /v1/compliance/review/cases/{case_id}
```

This differs from `GET /v1/compliance/review/cases`, the List Review Cases endpoint, which returns the cases of every organization that the API key can reach. Since Tomasz already knows which case he needs, the single-case path is the direct route. It is a read request; sending a conclusion on the case is a separate `POST` call.